Migration to adaptive thinking, where Claude decides how much to reason, touches three fields of a Claude API request on Claude 4.6 and later models or Claude Mythos Preview:

1. `thinking`: set it to `{type: "adaptive"}` and remove `budget_tokens`. On models where thinking is always on or on by default, the field can be omitted.
2. `output_config.effort`: set it to control thinking depth, starting from the recommended levels instead of converting the old budget.
3. `max_tokens`: leave enough room for thinking and for the response text.